**I'm moving our self-hosted Claude Managed Agents server to a different inference provider. I added the new credential to `.env` and restarted the Compose stack, but nothing changed. What did I miss?**

A restart doesn't reread `.env` or `docker-compose.yml`. On Docker Compose, after changing either file, run this instead of restarting:

```bash
docker compose up -d
```

The full procedure for changing the inference provider, meaning the service that receives the server's model calls, has four steps:

1. Put the provider's `inference` settings in the server's settings file.
2. Give the server that provider's credential.
3. Restart your servers, or run `docker compose up -d` if step 2 touched `.env` or `docker-compose.yml`.
4. Check the provider.

Your credential change falls under the exception in step 3.